A fantasy-football assistant on Claude Fable 5.2 switches on its trade-proposal tool the moment the league's trade window opens. A background timer appends the announcement wherever the transcript happens to end, and occasionally the Claude API replies with a 400. Text notices sent by the same timer succeed.

The announcement is a `tool_addition` block in an appended `role: "system"` message (beta `mid-conversation-tool-changes-2026-07-01`), which adds a tool without invalidating earlier `thinking` blocks. Its position is restricted: a tool change must follow a user message, such as the `tool_result` turn. Directly after a paused assistant turn that ends in a server-tool result, a text-only system message is accepted, but a tool change is a 400.

Have the timer queue the change. If the last turn is paused that way, resume it first, and send the tool change once a user message precedes it.